While tidying an inherited deployment script, Tobias finds two header lines on the request that uploads new plugin files. One names a beta and the other a date. He wonders which of them he can delete.

The request goes to Create Plugin Version in the Plugins API, which is open to Claude Enterprise organizations only. The header `anthropic-beta: ce-plugins-2026-09-01` is accepted there but not required, so he can remove it. Once it is gone, the request must send `anthropic-version`. A working call carries `anthropic-version: 2026-10-21` and no beta header:

```bash
curl https://api.anthropic.com/v1/organizations/plugins/$PLUGIN_ID/versions \
    -H 'Content-Type: multipart/form-data' \
    -H 'anthropic-version: 2026-10-21' \
    -H "Authorization: Bearer $ANTHROPIC_API_KEY" \
    -F 'files[]=@/path/to/file'
```

Tobias drops the beta line and keeps the version line. The bearer token stays an Admin API key with the `write:plugins` scope.